**Q: We want an internal AI certificate. A multiple-choice exam at the end should be enough, right?**

A: Anthropic's Enterprise AI Transformation Guide says otherwise. It dismisses multiple-choice tests as proving nothing and tells organizations to insist on demonstrated proficiency through real-world assessments. The guide does support certification itself, suggesting programs that validate competency while fueling ambition for continued growth. It advises designing multi-level credentials that run from foundational literacy through advanced practitioner status. A certificate built on this advice would therefore have several tiers and would be earned by showing skill in a real-world assessment.